**`trusted_device_credential_rotated` (Claude Compliance API activity)**

`trusted_device_credential_rotated` is returned by `GET /v1/compliance/activities` when the identity-verification credential of a trusted device was rotated to a new key. Trusted devices are devices enrolled on a user's account that can confirm the user's identity for sensitive actions. The `TrustedDeviceCredentialRotated` object has a string field, `trusted_device_id`, which identifies the device whose credential was rotated, for example "tdev_...".